After each test of her Claude Code plugin, a database developer lists the working folder to see whether a new SQL migration appeared. She wants a test to do the looking.

In Claude Code plugin evals, run with `claude plugin eval`, the `file_exists` grader is the pass/fail check for this. It takes `path` and `exists`, and it passes when a file that Claude created matches the `path` glob:

```markdown
---
type: file_exists
path: "migrations/*.sql"
---
```

Setting `exists: false` reverses the test, so the grader passes when no created file matches. She can use that form to confirm that the plugin leaves no `*.bak` files behind.

Only files created during the run count. An existing migration that Claude merely edits doesn't satisfy the grader. To check what a file contains, she needs a `regex` or `llm` grader pointed at `{ source: file, path: <path> }`.